Two teammates on a parking-appeal letter tool open the Claude Console to confirm that a city contractor finished connecting its Claude organization. One sees a status on the contractor's profile and the other sees none.

Roles can explain the difference. With Linked billing, in beta under Claude Platform OAuth, a customer's approval creates a connection between its Claude organization and one of the operator's user profiles, and the operator can see it in two places:

- **User profiles page:** the customer's profile appears as **Linked**. Only members with the Admin role see this status.
- **The OAuth app's Overview tab:** the customer is listed under **Linked customers**, along with the connection ID.

The team can compare that ID with the `connection_id` its back end stored from the code exchange. These views confirm the link, and the bill is checked separately.